**Q: My budget sheet has Claude Sonnet 5 jumping to $3/$15 on September 1, 2026, when the intro pricing ends. Should I keep that line?**

Remove it, because that increase will not occur. Claude Sonnet 5 launched on the Claude API at $2 per million input tokens and $10 per million output tokens, announced as introductory pricing through August 31, 2026. A rise to $3 input and $15 output per million tokens was scheduled for September 1, 2026. The $2/$10 price is now the standard price for Claude Sonnet 5.

For your sheet, a month of 100 million uncached input tokens and 10 million output tokens on Claude Sonnet 5 costs $200 + $100 = $300. The cancelled rates would have made it $450.